**A password prompt that blocks updates on older Mac installs**

Jun, a copywriter with a standard account on his own work Mac, gets asked for an administrator's name and password whenever Claude Desktop tries to update. The app was put in `/Applications` from the `.dmg` when the company began its third-party (3P) deployment.

macOS asks a standard user in that case, and also when the app came from a `.pkg` earlier than 7.37095.0. The fix is for IT to deploy the `.pkg` of Claude Desktop 7.37095.0 or later, using its MDM (device management) system, without repackaging it, while Claude Desktop isn't running. The `.pkg` must be at least as new as the app on the Mac, because macOS leaves a newer app unchanged and still reports success. Prompts can still appear on shared Macs, or before a bootstrap server's or the admin console's configuration has downloaded for the user.